**Changes to the verified-domain restriction on connectors**

An Enterprise admin can change whether connectors are limited to verified domains, and such a change is recorded in the Claude API's compliance activities feed, which is read with `GET /v1/compliance/activities`. The recorded activity includes `enforced`, a boolean, along with the `actor` behind the change. In the response, look for the `OrgConnectorDomainGuardUpdated` object, whose `type` is `org_connector_domain_guard_updated`.